Productboard is a product management platform. Teams use it to capture customer feedback, to plan features and initiatives, and to write specs. The Claude marketplace lists a Productboard connector, an integration that lets Claude work directly with the data a team keeps in the platform. A Productboard workspace admin needs to turn on MCP access first, and Claude sees only what the user can see in Productboard.